**Chronologically, the user typed first and my two jobs finished afterward. Shouldn't the message's blocks reflect that sequence?**

No, arrival time doesn't decide the layout. On Claude's Messages API, `tool_result` blocks come before any text in a `user` message, and async tools don't change that rule. Late results, the delayed outputs of calls you first answered with `status: "running"`, are `tool_result` blocks, so both of yours go first and the user's text follows them.

Between the two results, any order works. You can list them by finish time, by call order or however your queue returns them, because each block identifies its call through `tool_use_id`. If the message also answers a `wait` call, that answer is a `tool_result` too and sits ahead of the text.